# What Claude Tag knows in a new thread and in an old one

Claude Tag is Claude working inside Slack. Some complaints about it concern what carries forward into later threads, and others concern what reaches a session that is already running.

## Carrying instructions forward

Channel memory is what Claude keeps about a channel for later threads. Claude chooses what is worth saving there, so a preference mentioned in passing may be gone when the next thread begins. An explicit request makes an instruction stick:

```
remember for this channel: always post reports as a table
```

Asking Claude what it remembers about the channel shows whether the instruction was kept. Each channel has a limited memory budget, and a long entry crowds out everything else, so saved instructions should be short. A longer playbook belongs in a repository that Claude can read.

## Changes made after a session starts

In a channel, an admin may add a connection to a service while a thread is in progress. Claude isn't told about it, so in that thread it neither lists nor offers the service. The connection is still usable there: asking Claude to use the service by name works. A new thread picks the connection up with no prompting.

Direct messages are stricter. A session loads its connectors at the start, and an existing DM thread keeps the set it began with. A person who connects or reconnects a connector on claude.ai has to send Claude a new top-level direct message in Slack, because the older DM threads don't pick up the change.